A sailing club's race-briefing bot sorts incoming stream events by timestamp and skips any whose identifier it has seen. After word-by-word display was enabled, that step began failing on missing fields.

The new arrivals are the live-preview events of Claude Managed Agents, `event_start` and `event_delta`, requested through `event_deltas[]`. Neither has an `id` or a `processed_at` of its own. The only identifier they carry belongs to the event being previewed, and it appears in three places with the same value:

- `event_start.event.id`
- `event_id` on every `event_delta`
- `id` on the buffered event, such as the finished `agent.message`

The bot should route preview events around its sort-and-skip step. Treating the shared value as unique per event would discard every delta as a repeat, and possibly the final message as well. The value works as a join key: deltas are appended in arrival order under it, and the buffered event is matched by it.